`IZoomVideoSDKShareSource` is the virtual share source interface in the Zoom Video SDK for Windows, with the callbacks `onShareSendStarted` and `onShareSendStopped`. The first delivers an `IZoomVideoSDKShareSender*`. That sender's `sendShareFrame` method has a single-buffer overload taking width, height and frameLength with no rotation argument, and a Y/U/V overload that adds rotation. The partner-built Zoom plugin (anthropics/knowledge-work-plugins) lists the declarations in its Windows reference.

```cpp
class IZoomVideoSDKShareSource {
public:
    virtual void onShareSendStarted(IZoomVideoSDKShareSender* pSender) = 0;
    virtual void onShareSendStopped() = 0;
};

class IZoomVideoSDKShareSender {
public:
    virtual ZoomVideoSDKErrors sendShareFrame(char* frameBuffer,
                                             int width, int height,
                                             int frameLength) = 0;
    virtual ZoomVideoSDKErrors sendShareFrame(char* yBuffer, char* uBuffer, char* vBuffer,
                                             int width, int height,
                                             int frameLength,
                                             int rotation) = 0;
};
```